A freelance developer working in a client's AWS account hits `AWS authentication failed` in Claude Code. He juggles several AWS identities and can't tell whether his sign-in expired or he lacks access. The message means the AWS provider returned a 403 or Amazon Bedrock returned a 401, and these steps narrow it down.

First, refresh the AWS credentials in case they expired. Run the `awsAuthRefresh` command named in the message when one is set, or refresh the SSO sign-in, access keys, API key or proxy token by hand.

If the credentials are current, confirm that the required IAM permissions are attached to the identity in use and that the selected model is enabled for the account and region.

To see which identity the requests use, run:

```bash
aws sts get-caller-identity
```

If the hint says credentials are managed by this environment, retry or contact the administrator instead.